A newly promoted line manager is chairing his first production meeting and wants to know how far down the page he must read before people sit down.

The morning page from the `daily-production-report` skill in Claude for Manufacturing leads with what the meeting acts on and keeps all the evidence below it. It has six parts, in this order:

1. Safety blocks
2. Freshness banner, showing source ages and the shifts the day holds
3. Headline figures
4. Today's actions
5. Floor view, a schematic of the floor
6. The detail

The detail holds every table the report has always held: output against plan, OEE per asset or line, downtime rankings, priced losses, week-over-week movers (omitted when no earlier day exists), exceptions, reschedule proposals, then sources, methods and assumptions. Those tables are collapsible but never removed.